Anthropic won't connect to an MCP tunnel in Claude Enterprise unless that tunnel has a certificate authority (CA) certificate. The CA certificates are the basis for verifying the server certificate that the organization's proxy presents, and revoked or expired ones don't count in that check. Both private keys involved, the CA's and the server certificate's, remain in the organization's hands. This verification is part of the tunnel's TLS session, the encryption layer that runs from Anthropic to the proxy.